**Q:** I heard "dynamic workflows" in a meeting and figured it meant one Claude agent that changes its plan as it goes, so token use would look like a single agent's. Did I get that right?

**A:** Not quite. In Claude Managed Agents, which is in beta, dynamic workflows are many agents working through a job's pieces in phases. They suit a team of agents, or work that fans out into lots of parts.

That changes your token assumption. Every agent in a run uses tokens, so usage comes from all of them together, and the session needs a budget. When you set that budget, note that the amount is in cents: "500" means $5, not $500. Also verify that Managed Agents is available on your platform, since some platforms lack it.